The command-development skill's README, in Anthropic's plugin-dev toolkit for Claude Code, lists four enhancements as remaining and in progress. They are advanced workflows (multi-step command sequences), testing strategies (how to test commands effectively), documentation patterns (best practices for command documentation), and marketplace considerations (publishing and distribution). The README keeps these separate from the three enhancements it marks as completed.